Prompt length, output length, and thinking effort all affect how long a given Claude request takes, so two calls to the same model can differ in speed. For comparing models with one another, Anthropic publishes labels relative to the current lineup: Fastest for Claude Haiku 5.5, Fast for Claude Sonnet 5.6, and Moderate for both Claude Opus 5.6 and Claude Fable 5.2. This rating is called comparative latency.